**Q: Just checking: when the model-update skill in anthropics/financial-services changes the forecast, it shows next year as well as this year, yes?**

Yes. In Step 3, "Revise Forward Estimates", the skill's table sets old estimates against new ones, with the change, for both the current fiscal year and the next fiscal year. It does so for three lines: revenue, EBITDA (earnings before interest, taxes, depreciation and amortization) and EPS (earnings per share).

The step also has Claude explain which assumptions are changing and why. The revenue growth rate and the margin assumption are each written in this form:

```
old → new (reason)
```

Any new items, such as restructuring charges or one-time gains, are listed as well.